**Am I right that the Zebra BI plugin for Claude only works with files saved on my own computer?**

No. The plugin's `data-source` skill accepts three kinds of dataset: a local CSV or Excel file, an Excel file stored in SharePoint/OneDrive, or a Power BI semantic model reached through a Power BI/Fabric MCP. Local files are just the first of those.

Whichever you use, `data-source` resolves the dataset once and remembers it. It also profiles the data, looking at properties such as its encoding and date order.